**45,000 tokens removed from a 128,000-token budget**

An agent loop has a task budget (an advisory token allowance) of 128,000, and its client code has compacted away messages that used 45,000 tokens. The countdown should resume at 83,000. With the Claude API's Python SDK, the client keeps that spend in a variable and passes the difference as `remaining`. The feature is in beta.

```python
client = anthropic.Anthropic()
tokens_spent_so_far = 45000

with client.beta.messages.stream(
    model="claude-opus-5-6",
    max_tokens=128000,
    output_config={
        "effort": "high",
        "task_budget": {
            "type": "tokens",
            "total": 128000,
            "remaining": 128000 - tokens_spent_so_far,
        },
    },
    messages=messages,  # the compacted history
    betas=["task-budgets-2026-03-13"],
) as stream:
    response = stream.get_final_message()
```